`ce-plugins-2026-09-01` and `telemetry-destinations-2026-08-11` were two Claude Platform beta headers that stopped being required in mid-December 2026.

| Header | API | No longer required from |
|---|---|---|
| `ce-plugins-2026-09-01` | Plugins API | December 14, 2026 |
| `telemetry-destinations-2026-08-11` | Telemetry destinations API (OpenTelemetry export) | December 16, 2026 |

In both cases the feature had left beta. The Plugins API added a condition: a request sent without its beta header had to include a valid `anthropic-version` header. Omitting that beta header also switched `content_scan.reason` values from hyphens to underscores.